By the time `ant beta:worker run` starts in a production session container for a self-hosted Claude Managed Agents server, the work item's secret should already sit in a file readable only by the container's user, with the path in `ANTHROPIC_WORK_SECRET_FILE`. The container can create that file itself and launch the worker afterward. For it to have the secret to write, one option is to pipe the secret to the container's standard input.